**Q: When the Claude for Manufacturing breakdown skill reports a number of prior work orders, where does that count come from?**

It is supposed to come from a query result. The breakdown-diagnosis skill in Anthropic's Claude for Manufacturing plugin tells Claude to run both history searches as queries, in code: one filter on the asset's ID, and one across every asset of the same model on the symptom's own words. The work orders each query returned are recorded by number in the figures block, defined in `../../shared/computed-figures.md`.

The skill gives its reason: claims such as "This asset has eleven prior records" and "the sister machine has no bearing history" have both been wrong when written from memory. A count is therefore printed from the filter, and an absence names the filter that came back empty.